**Owner tasks at claude.ai/admin-settings/tags**

The claude.ai tags page (https://claude.ai/admin-settings/tags) holds the project tag work that stays with an organization owner:

* archiving or restoring a tag key, or a value on its list
* switching a tag key between **Predefined values only** and **Any value**
* making a tag key required on newly created projects
* allowing a tag key on chats and sessions, or requiring it on new ones

The Claude Admin API, whose project tag endpoints are in beta, also can't create tag keys or projects.